**What Claude Code's safety_event recorded**

*Q: I inherited logs containing `claude_code.safety_event`. What triggered these, and did somebody have to switch them on?*

Those records come from Claude Code v2.1.307 through v2.1.311. The OpenTelemetry event covered cases such as:

- A check refusing a tool call or requiring a permission prompt, though some calls were excepted and produced no safety event
- The sandbox's network proxy refusing a connection or request
- A hook blocking a result or the end of a turn

Nobody enabled it specifically. It had no setting of its own and was exported along with Claude Code's other events. Claude Code v2.1.312 and later don't send it, so for refused tool calls use `claude_code.tool_decision`.